**Q: I just found the Zoom plugin for Claude. What kinds of transcription jobs does its `scribe` skill actually cover?**

The `scribe` skill is part of the partner-built Zoom plugin for Claude in the anthropics/knowledge-work-plugins GitHub repository, and it describes six high-level scenarios for transcribing with Zoom Scribe:

1. On-demand upload transcription, for one file and an immediate transcript.
2. Batch S3 archive transcription, for call archives or media libraries already in S3.
3. Zoom recording export plus re-transcription.
4. Compliance/QA processing, for transcripts generated offline.
5. A customer support voice-to-insights pipeline that feeds operational analytics.
6. Browser microphone incremental transcripts, updated every few seconds.

The first scenario uses fast mode, the second and fourth use batch mode, and the sixth repeats fast-mode uploads on short audio chunks.